Two callbacks watching the same tool call can disagree: one auto-approves it while another refuses it. The Claude Agent SDK settles such conflicts among matching hooks by applying whichever result is most restrictive, so here the refusal wins. The values being compared are what each hook returns in `permissionDecision`, inside `hookSpecificOutput`, on an event such as `PreToolUse`, which fires before the tool runs.